**Q: Which credential do I need to read Access Transparency events, and does setup order matter?**

Two kinds of key can read them: a Compliance Access Key or an Admin API key. The events, which record views of your covered content by Anthropic personnel, arrive as `anthropic_access` activities on the Compliance API Activity Feed.

Order does matter:

1. Turn on the Compliance API.
2. Read the Activity Feed with either kind of key.

If you choose an Admin API key, create it after the Compliance API is on. An Admin API key created earlier can't read the feed. A team that already uses an older Admin API key needs a new one, or a Compliance Access Key, for this job.